**Revoke one row only: correcting a wrong CA file**

Revoking a certificate authority (CA) that a Claude Enterprise MCP tunnel is using makes its requests fail. So when the wrong file seems to have been added, the Owner limits the revocation to the newly added row and then adds `ca.crt` a second time. The evidence for a wrong file is a fingerprint mismatch: the full value that the Owner copies from the new row differs from the local SHA-256 fingerprint, which this command prints from the directory containing `ca.crt`:

```bash
openssl x509 -in ca.crt -noout -fingerprint -sha256 | cut -d= -f2 | tr -d : | tr A-F a-f
```